**Worked Example: From Opening Message to Career Map**

Maya, a biology student, is working through the career exploration exercise in "AI in career planning," a lesson from Claude Academy's AI Fluency for Students course. Her first message to Claude contains the three things the lesson asks for: her background, her purpose, and who makes the decision.

> "I'm a third-year biology major and I worked one summer in a campus lab. I'm exploring career options and want help researching them and reflecting on them. I want to discover what's right for me, so please don't decide for me."

After some research, she moves to self-reflection, where the AI does the asking:

> "Now ask me questions. Cover what energizes me and what drains me in my current activities, and which trade-offs I'd accept, like salary versus flexibility or stability versus growth. Ask about my values and how different careers might align with them, what success means to me beyond job titles, and which skills I enjoy using versus ones I just happen to have."

While answering, Maya notices that she is competent at bench work but enjoys explaining results more.

She then builds her career map, the exercise's closing record. She asks Claude to summarize potential paths from the discussion and picks two roles herself, within the 2-3 the lesson suggests. She notes the skill gaps between her current position and those roles, then saves the exploration to consult later.

One gap is presenting to non-scientists. The lesson holds that skill building with AI needs specific goals and active practice, and that passive consumption does not qualify. Maya therefore sets the goal of explaining her lab project in plain language and rehearses it with Claude as coach.